One email from a pump maker brings six attachments, each describing a different part, and the clerk logging incoming work asks whether to open six records or one. The customer-inquiry-intake skill in Anthropic's Claude for Manufacturing plugin settles it with this rule for requests for quotation (RFQs): "A multi-attachment RFQ is one inquiry with several line items, never several inquiries."

The reason given is commercial. Splitting the package into separate inquiries loses the fact that the customer is asking for the parts together, and the skill says that fact is often the whole commercial point. Claude accordingly treats the clerk's email as a single inquiry with the parts as line items. Differences among the parts do not change this, because each part can carry its own delivery date, quantity and certification.